**Best practices for custom subagents in Claude Code**

A custom subagent in Claude Code is a specialized assistant you define, with its own system prompt and tool access. Three practices apply when building one. Design it to be focused, so that it excels at one specific task. Limit its tool access to only the permissions it needs, for both security and focus. Check project subagents into version control, which is how you share them with your team.